`quiet_client = Anthropic(open_telemetry=False)` creates an Anthropic Python SDK client that produces no OpenTelemetry spans for its Claude API calls. A span is the record of one traced operation. The scope of the setting is the client being constructed, so it is a per-client switch and not a change to the whole program's OpenTelemetry setup.

```python
from anthropic import Anthropic

quiet_client = Anthropic(open_telemetry=False)

message = quiet_client.messages.create(
    model="claude-opus-5-6",
    max_tokens=1024,
    messages=[{"role": "user", "content": "Hello, Claude"}],
)
```